**Q: After I added `prependPlugins` with our mod's id to managed settings, `allowManagedModsOnly` stopped having any effect in Claude Code. Related?**

Very likely. `allowManagedModsOnly` is an option on the built-in guard, the policy mod in Claude Code that checks users' mods (plugins that run code inside Claude Code). The guard's options apply only where the guard loads. Once you set `prependPlugins`, the list of mods that run before users' mods, you have to name the guard in that list to keep it:

```json
{
  "prependPlugins": ["acme-guard@acme-tools", "sec-default@builtin"]
}
```

Claude Code follows the order you list, so here `acme-guard` runs first and the guard second. Where the guard doesn't load, no option applies, and that covers `allowModsToOverrideDenyRules` too.